**Reviewing a pull request that calls `claude-opus-4-8` and never mentions effort. The author says the API picks a middle setting by default. Should I trust that?**

No, the default was `high`. As of the Claude Opus 4.8 launch on May 28, 2026, a request that left the effort parameter unset ran at the `high` level. That default was the same across all surfaces, including the Messages API that this pull request calls and Claude Code. If the author wants a level other than `high` on Claude Opus 4.8, the request needs to set the effort parameter explicitly.